Transcripts of parliamentary debates run to about 80,000 tokens each. A civic-tech developer splits one into speeches herself and plans to submit them all in a single call to `voyage-context-4`, having seen a context length of 120,000 tokens listed for it.

`voyage-context-4` and its previous generation, `voyage-context-3`, are contextualized chunk embedding models from Voyage AI by MongoDB, an outside provider (Anthropic has no embedding model). Their chunk-level vectors capture full document context, and they are called with `contextualized_embed()` in the `voyageai` Python package.

The larger number carries a condition. For both models, the 120,000-token limit applies only when `enable_auto_chunking` is set to `true`. Without that setting, the total number of tokens across all inputs can't exceed 32,000, a cap on the sum and not on each speech. She can set `enable_auto_chunking` to `true`, which covers an 80,000-token transcript, or keep each call's inputs within 32,000 tokens in total.